While setting up a TypeScript project for a recipe planning assistant, a developer wonders which packages he needs. His pantry inventory sits behind a local Model Context Protocol (MCP) server, and he wants his code to open that connection and hand the server's tools to Claude.

The Anthropic TypeScript SDK covers the conversion step with its client-side MCP helpers, which translate between MCP types and Claude API types. They work alongside an MCP SDK, which the app uses to manage the connection, so both packages are installed:

```bash
npm install @anthropic-ai/sdk @modelcontextprotocol/sdk
```

Here `@anthropic-ai/sdk` is the Anthropic SDK and `@modelcontextprotocol/sdk` is the TypeScript MCP SDK. With both present, he can pass the server's tools through `mcpTools(tools, mcpClient)` and use the result with `client.beta.messages.toolRunner()`, which handles tool execution automatically.